**Keeping a connector usable during an identity provider problem in Claude Enterprise**

An identity provider issue doesn't have to cut Claude Enterprise members off from a connector. If the automatic connection through the provider fails, they can fall back to signing in with their own account, provided the connector has both connection methods turned on. The order is fixed: Claude attempts the identity provider route first, and personal sign-in remains available if it fails. The two methods are named Managed authorization, which is in beta, and Individually, and they belong to the "How members connect" setting of a custom role.